**I've run call centers for years, and I assumed the Anthropic and Vapi voice webinar is just about writing better phone scripts. Am I right?**

No, its pitch goes in the opposite direction. The description of "Voice and Intelligence: Building the Human Interface for Customer Experience," the on-demand webinar from Anthropic and Vapi, argues that scripted phone systems can only handle what their script anticipated. It then claims that most callers want something the script did not foresee. The remedy it proposes is voice agents that reason, which it says can still handle those unanticipated requests. These are the webinar page's own arguments, offered as the premise for the conversation between Vapi's Nikhil Gupta and Anthropic's Marius Buleandra.